**The CrowdSec Skill for Claude: An Overview**

CrowdSec is one of the plugins listed in the Claude marketplace. It takes the form of an operational skill, aimed at the practical work of installing, configuring, operating and debugging CrowdSec. The marketplace listing summarizes its purpose by saying that it "turns Claude into a hands-on CrowdSec operator."

The software that the skill manages is the CrowdSec Security Engine. A user works with it directly from the terminal, and the skill applies to three kinds of environment: bare-metal machines running under systemd, Docker, and Kubernetes.

Its scope is described as the full operational lifecycle of CrowdSec. That lifecycle begins with installation and upgrades and continues through the management of hub collections, the deployment of bouncers, and the setup of the WAF/AppSec component. It also includes enrollment in the CrowdSec Console, LAPI/CAPI connectivity, and migration from fail2ban. The cscli tool is among the subjects covered as well.

Since a single skill serves several environments and many tasks, the listing describes three things that it does to match a request to the situation. According to the listing, the skill detects the user's environment automatically. It verifies that the version of CrowdSec in use is up to date and comes from the official repository. It then routes each request to the right operational workflow.